Suppose a team inherits a service that sends requests to `claude-opus-4-8` and wants to know whether the model remains supported. Two pieces of information settle the matter: where Claude Opus 4.8 stands in its lifecycle, and what has been committed about its retirement. Both are tracked for each Claude model, so the same lookup works for any other model the service uses. The place to check is https://platform.claude.com/docs/en/about-claude/model-deprecations, the Claude Platform page named Model deprecations.